A board game publisher has Claude lay out rulebook PDFs. The developer's loop reads `file_id` straight off each item in `response.content` and never gets an ID.

The loop stops too shallow. When an Agent Skill (here Anthropic's `pdf` Skill, run through the code execution tool) creates a file in the Claude Messages API, the Python SDK path to its ID has three levels. First comes an item in `response.content` of type `bash_code_execution_tool_result`. Its `.content` is an object of type `bash_code_execution_result`. That object's own `.content` is a list of `bash_code_execution_output` blocks, each with a `file_id`.

```python
file_ids = []
for item in response.content:
    if item.type == "bash_code_execution_tool_result":
        result = item.content
        if result.type == "bash_code_execution_result":
            for output in result.content:
                file_ids.append(output.file_id)
```

Each collected ID is then passed to the Files API, which is the required way to download the file.